**Q: Isn't Claude Code just a terminal tool? Half of our engineers live in their editor and never open a shell.**

The terminal is only one of four places that Anthropic names for Claude Code. Its Claude enterprise solutions page says teams can build, debug and ship using natural language from the terminal, an IDE, Slack or the web. Engineers who prefer their editor can use it from the IDE, and others can reach it from Slack or the web. Anthropic sums this up with the line "Claude Code works wherever your team does." For organizations, Claude Code is among the products that Claude Enterprise gives every employee secure access to, alongside Chat, Claude Cowork and the company's connectors.